At the start of every session, a startup CTO pastes the same reminder to Claude Code: leave `.env`, `package-lock.json` and the `.git/` folder alone. She wants a rule that doesn't depend on remembering to type it.

A `PreToolUse` hook runs a script before a tool call. With the matcher `Edit|Write`, the script checks the target file path against protected patterns. On a match, it writes a message to stderr and exits with code 2:

```bash
echo "Blocked: $FILE_PATH matches protected pattern '$pattern'" >&2
exit 2
```

Claude Code then blocks the edit before it runs and passes the message to Claude as feedback, so Claude can adjust its approach.

The hook alone is not full protection. It covers the `Edit` and `Write` tools, and Claude can still change those files with shell commands. `Edit` deny rules under `permissions.deny` block some such commands, and the sandbox limits which files commands can write to.